**We have one PHP backend and one Ruby backend, and each manages its own MCP client. What do we install so they can use Anthropic's MCP helpers?**

Each language pairs the Anthropic SDK with an official Model Context Protocol (MCP) library. The PHP client-side MCP helpers use the official MCP PHP SDK, `mcp/sdk`:

```bash
composer require "anthropic-ai/sdk" "guzzlehttp/guzzle:^7" "mcp/sdk"
```

The Ruby helpers use the official `mcp` gem:

```bash
bundle add anthropic mcp
```

In both languages, the helpers are functions that convert MCP tools, prompt messages and resources into Claude API types, so you don't write that conversion code by hand.